**The consequential-action gate in the termination-review skill**

Anthropic's claude-for-legal repository includes an employment-legal plugin for in-house employment law work. One of its skills, `/termination-review`, runs a checklist over a planned termination. The skill describes its role narrowly: it checks a termination decision but does not make it, and the conversation with the employee remains the manager's job.

Even a check can push an organization toward action, so the skill places a gate in front of two outputs: a "Go" recommendation and a term-day checklist marked ready. Before producing either, Claude is instructed to open the plugin's configuration file and read the heading `## Who's using this`:

```
~/.claude/plugins/config/claude-for-legal/employment-legal/CLAUDE.md
```

The value that matters there is the user's Role. When it is **Non-lawyer**, the gate applies, and Claude is to ask whether the termination has been reviewed with an attorney. A yes lets the review proceed. A no leads Claude to supply a brief that the user can take to an attorney instead.

The rule at the gate is strict in one direction and permissive in another. Claude may not produce a "Clear to proceed" output beyond this point without an explicit yes. It may, however, hand over a document marked DRAFT and flagged for attorney review.

The skill gives its reason in the message shown to the non-lawyer. Terminating an employee has legal consequences, it says, and "wrongful-termination, discrimination, retaliation, and wage-law claims all trace back to how this decision is structured."